How much has each Claude Enterprise member spent since June 1, 2026? A single row per member answers it, and by default the biggest spender comes first. The Python SDK code below prints every member's ID beside their month-to-date amount in minor units, such as cents.

```python
client = anthropic.Anthropic()

cost_rows = client.beta.organization.analytics.cost.list(
    starting_at="2026-06-01T00:00:00Z",
    actor_types=["user_actor"],
    group_by=["actor"],
    limit=1000,
)

for cost_row in cost_rows:
    actor = cost_row.group.actor
    if actor is not None and actor.type == "user_actor":
        print(f"{actor.user_id}: {cost_row.cost.amount}")
```

The data comes from the Usage and Cost Analytics API, through `client.beta.organization.analytics.cost.list`.